Take a workload of 4 million input tokens and 1 million output tokens. At $5 per million for input and $25 per million for output, it costs $45, and the Batch API's 50% discount on input and output brings that to $22.50. With prompt caching, a million tokens costs $6.25 to write for 5 minutes, $10 to write for 1 hour, and $0.50 to read. These are the rates charged for Claude Opus 4.8.